"In a few days" is a relative term, and "by Friday January 24" is a specific date. When a customer is told when something will happen, the second form is the one to use: an exact date or time in place of a relative phrase. Claude receives this instruction from `/draft-response`, the skill for drafting customer-facing responses in the customer-support plugin of Anthropic's knowledge-work-plugins repository.